**Cached thinking blocks count as input tokens**

Thinking blocks read from the Claude prompt cache are counted as input tokens in Claude API usage metrics. These blocks contain reasoning from previous assistant turns that the application passed back, often during tool use, and that was cached along with other request content. Since they show up on the input side when retrieved, include them when calculating costs and when setting token budgets.